`--admin` and `--scope "org:admin"` are the two ways `ant auth login`, the sign-in command of the Claude Platform `ant` CLI, requests the `org:admin` scope for a Claude Console organization. With `--admin`, the scope is added to those a sign-in already requests. With `--scope "org:admin"`, the token manages the organization but can't call Claude. Switch to the second form if the login fails with `This organization doesn't allow signing in without an API key`.

```bash
ant auth login --profile admin --admin
# fallback after that error:
ant auth login --profile admin --scope "org:admin"
```